**Q: I'm new to Claude Code's sandbox. If I have API tokens exported in my shell, are they hidden from the commands Claude runs in there?**

Not through the `sandbox.credentials.envVars` setting unless you fill it in. That setting is unset by default, which means it protects no environment variables. To shield a variable from sandboxed commands, add an object to the array with a `name` and a `mode`. The mode is either `"deny"` or `"mask"`, and a `mask` entry can carry optional extra fields, such as `extract` or `injectHosts`, that refine how masking works.

```json
{
  "sandbox": {
    "credentials": {
      "envVars": [
        { "name": "NPM_TOKEN", "mode": "deny" }
      ]
    }
  }
}
```

This minimal example keeps `NPM_TOKEN` out of the environment that Claude Code starts sandboxed commands with.